# Decision guide: submit connectors in the Claude Console or contact support?

This guide is for developers seeking review of a connector for sign-up from your connector. That feature adds a dialog box in Claude offering **Continue with Claude** to people who add the connector. Signing in with Claude is a Beta Service and might not be suitable for production use.

A connector review request can be stopped or canceled in two ways: by certain data settings on your Console organization, or by a change to your OAuth app that starts an app review. Each question below covers one of them.

**Does your Console organization have a data setting such as zero data retention, HIPAA readiness, or a customer-managed encryption key?**

- If it does, submitting connectors in the Console isn't possible for your organization. Take the request to Anthropic support.
- If it doesn't, this restriction doesn't apply. Go on to the next question.

**Did a change to the OAuth app start an app review while your connector request was open?**

- If so, that request has been canceled. Make a new connector review request once the app's review is over.
- If not, this cause of cancellation doesn't apply to your request.

For example, a team that edits its app while waiting on a connector review, and thereby starts an app review, asks again after that review finishes. A team whose organization already uses a customer-managed encryption key follows the other route: it goes to Anthropic support, since the data setting is what blocks the Console submission.